**Q: We mapped score against effort for our previous Claude model and got a roughly straight line. For the new family, can we run both extremes and interpolate?**

I wouldn't. Effort curves belong to each model family, so the old shape tells you little about the new one, and the curves are not always monotonic. Among measured cases, one family scored better at medium effort than at high, and one score curve had a knee, a bend in the middle, that sampling only the endpoints cannot see. A line drawn between the lowest and highest settings would hide both. Measure the intermediate levels that matter to your decision on your own eval, and check that realized thinking tokens change as effort rises.